Sprites is a plugin listed in the Claude marketplace, presented under the line "Let Claude manage your Sprites". It works through an MCP server that gives full access to create and manage all of a user's sprites, and the listing describes this access as provided "in a safe way". Each sprite, by the listing's definition, is a persistent Linux computer that serves as a hardware-isolated execution environment for arbitrary code.